**Getting the list of threads in a Zoom mailbox**

An app that needs the email threads held in a mailbox can ask the Zoom Mail API for them with one `GET` call against the base URL `https://api.zoom.us/v2`:

```
GET https://api.zoom.us/v2/emails/mailboxes/{email}/threads
```

Because this call lists threads rather than addressing one, its path has no `{threadId}` segment. In the Mail endpoint inventory of the Zoom plugin's rest-api skill (anthropics/knowledge-work-plugins), its summary reads "List email threads from the mailbox" and its operation ID is `list_email_threads`.